**My build just failed in VS Code. Do I really have to copy the whole error log into Claude's chat every time?**

No. With version 2.1.339 or later of the Claude Code VS Code extension, Claude can look up what you ran in VS Code's integrated terminal from the chat panel, and it can also see which files you have open. You can type "why did my build fail?" and leave the output where it is.

Be aware of what that output may contain. Terminal text can include secrets, or the contents of files that you keep from Claude. The extension masks likely secrets in the output Claude looks up, but the masking can miss some, so don't treat it as a guarantee.